**Q: Our MCP endpoint has a query string on it that selects the tenant. Will that work with workload authorization grants in self-hosted Claude Managed Agents?**

It won't meet the requirements. For workload authorization grants, the beta feature through which a self-hosted Claude Managed Agents server gets an OAuth access token per agent, the MCP server's URL has to use `https`, carry no query, and contain no `%` character. That last rule excludes percent-encoded characters in the path. The server must also use the streamable HTTP transport. A URL such as `https://mcp.example.com/tickets` has the right shape, so ask the MCP server's owner for an address in that form.